**My plugin source lives in `./src` and I load it with `--plugin-dir`. How do I point the Claude Code eval runner at that?**

Use the `name@inline` target of `claude plugin eval`. It runs every case of a plugin folder that you load through `--plugin-dir`. For the name, use the one declared in the plugin's `plugin.json`:

```bash
claude --plugin-dir ./src plugin eval my-plugin@inline
```

In this example the folder is `./src` and the manifest names the plugin `my-plugin`. The `@inline` target needs Claude Code v2.1.349 or later, which is newer than the v2.1.269 minimum for plugin evals in general. Check with `claude --version` and upgrade with `claude update` if needed.